**Prompting for recording consent in the Zoom Video SDK for Web**

When a host asks for consent to individual recording, an app using the Zoom Video SDK for Web should put a consent dialog in front of the user. The app recognizes the request by a `state` value of 'Ask', which arrives in a payload together with a `userId`. That payload belongs to the `individual-recording-change` event. In the code below, `showRecordingConsentDialog` is the function name used in the Zoom plugin's example for opening the dialog.

```javascript
client.on('individual-recording-change', (payload) => {
  if (payload.state === 'Ask') {
    showRecordingConsentDialog();
  }
});
```